**Q: I've interviewed for years and trust my read on people. I assume Anthropic's interview-prep skill is fine with an experienced interviewer deciding on instinct?**

It points the other way. The interview-prep skill, in the human-resources plugin of Anthropic's anthropics/knowledge-work-plugins repository, calls for candidates to be scored, and its principle reads "Use rubrics, not gut feelings." A rubric here is a consistent rating scale with clear descriptions of what each level looks like. The skill also recommends a diverse interview panel, and the reason it gives is "Multiple perspectives reduce bias." Scoring and the diverse panel are two of its five interview design principles.